Kwame, an engineer at an architecture firm on Claude Enterprise, has a spreadsheet with two columns, one holding group IDs and one holding people's IDs. He is unsure where each value belongs when he asks the Claude API to put a person in a group.

The Add RBAC Group Member endpoint splits the two. The ID of the RBAC Group is the string path parameter `rbac_group_id`, so it becomes part of the URL. The ID of the User travels in the JSON body as the string parameter `user_id`.

```
POST /v1/organizations/rbac_groups/rbac_group_012rppKaSVsmTo6NqRDXQXNF/members

{"user_id": "user_01WxYzAbCdEfGhJkMnPqRsTu"}
```

Each spreadsheet row supplies one path value and one body value. Only Claude Enterprise organizations can use the endpoint, and rows naming identity-provider groups (source type `"scim"`) cannot be processed this way.